MCP tasks, as announced on Nov 6, 2026, were in public beta in the Claude Code terminal. Using them required an MCP server that supports tasks and is connected on protocol revision 2026-07-28. At that date, VS Code and the desktop app did not have the feature yet. A task is a tool call that Claude Code moves to the background while the server runs it.